**Code review: a manual tool-use loop in the Anthropic Python SDK**

The submitted loop drives a Claude API agent. `MODEL`, `TOOLS`, `messages` and `execute_tool` are the author's model ID, tool definitions, conversation and tool dispatcher.

```python
for _ in range(6):
    r = client.messages.create(
        model=MODEL,
        max_tokens=2048,
        tools=TOOLS,
        messages=messages,
        cache_control={"type": "ephemeral"},
    )
    print(r.usage.input_tokens)
    messages.append({"role": "assistant", "content": r.content})
    calls = [b for b in r.content if b.type == "tool_use"]
    if not calls:
        break
    messages.append({"role": "user", "content": [
        {"type": "tool_result", "tool_use_id": tu.id,
         "content": execute_tool(tu.name, tu.input)}
        for tu in calls
    ]})
```

**Loop shape: approved.** The response content goes back as an assistant message, the `tool_use` blocks are gathered, and the loop ends when none exist. Otherwise one user message carries a `tool_result` block for each call, matched by `tool_use_id`.

**Caching: approved.** Passing `cache_control={"type": "ephemeral"}` as a top-level argument on every turn keeps prompt caching active across the conversation.

**Logging: change requested.** `input_tokens` is only one of three parts of the context total. Add the tokens read from and written to the cache:

```python
u = r.usage
seen = (
    (u.input_tokens or 0)
    + (u.cache_read_input_tokens or 0)
    + (u.cache_creation_input_tokens or 0)
)
```

**Growth: needs a plan.** Nothing here removes anything from `messages`. If one tool returns a very large payload, it rides along in the context window on all later turns, well after the agent has taken what it needed from it.